**Q: If we amend a protocol and add new risks, only newly enrolled participants need the updated consent form, right? I'm going by the clinical-trial-protocol skill.**

No. Anthropic's clinical-trial-protocol skill (anthropics/healthcare repository) says re-consent is required when a protocol is amended with new risks. The amended informed consent form (ICF) is submitted to the IRB (institutional review board), and both currently enrolled and new participants sign the updated form.

On documenting consent in general, the skill has the ICF signed and dated by the participant or their LAR (legally authorized representative) and by the person obtaining consent. The original stays in the study records, the participant receives a copy, and the consent is documented in the medical record.